**Getting a team's channel onto its own limited runners**

When only a few members may use a set of self-hosted runners, assigning a Slack channel or workspace to it is a job for an organization owner working in claude.ai, as is reversing the assignment. Writing the pool's ID to `environment_id`, the setting for where sessions run, gets a `400` with `runner_pool_restricted` from the Claude Tag API, or `slack_channel_set_up_settings_refused` when the request also set the channel up. Claude Tag calls such runners a restricted pool. The API is a beta available to Claude Enterprise organizations only.